**Q: My Zoom integration is a static front end. I was going to keep the SDK Secret in the JavaScript and build the signature in the browser, since I'm only using the embedded view. That's allowed there, isn't it?**

It isn't. Both views of the Zoom Meeting SDK for Web, the full-page Client View and the embeddable Component View, require a JWT signature generated by a backend server. The zoom-meeting-sdk-web skill in the partner-built Zoom plugin states the warning directly: "Never expose your SDK Secret in frontend code!" You need a backend auth endpoint that holds the secret and produces the signature. The browser fetches that signature and passes it as `signature` when it calls `ZoomMtg.join()` in Client View or `client.join()` in Component View.